**How the denial text is assembled**

*If I fill in the custom message for Inference hooks, does it replace the reason our server sends back?*

It's appended, not substituted. When your AI security server denies a request or a file through Inference hooks (Claude Enterprise), the end user reads your server's per-request `deny_reason` first, if it supplied one. A blank line follows, then the text from **Custom blocked prompt message**. That field takes up to 500 characters and typically names who to contact or where to request an exception.

Leave it empty and a built-in default tells the user to contact their administrators. If you'd prefer that people see only the `deny_reason`, switch the appended message off entirely.